During lesson prep, a high school chemistry teacher keeps adjusting a quiz he made with Claude as an artifact. He fixes one word, goes back to the conversation, types a request, returns to check the result, and repeats. The back-and-forth takes longer than the edits themselves. Anthropic's beta for asking Claude from inside an artifact, announced in the Claude changelog on November 30, 2026, targets this pattern. According to the changelog, users can ask Claude to change an artifact from inside it, "so small tweaks no longer mean switching back to the chat." For the teacher, renaming a question or changing a heading can be requested while the quiz stays in view. The beta was rolling out to some Pro, Max, and Ultra accounts, so he would need an account it had reached.